A developer runs an expert question-answering app where each question has one exact answer. A little more speed would be welcome, but the worry is how many answers would turn wrong.

The closest measurement for Claude Platform's elapsed-time technique is Humanity's Last Exam (HLE), a set of expert-written questions graded against reference answers. The technique appends a sentence saying time matters to the task and adds a clock such as `[elapsed 252s]` before each request. With both, a single Claude Opus 5.5 agent at `medium` effort took 14% less time and cost 9% less on the typical question.

The accuracy result depended on the grader. Judged by Claude Opus 5, the score was 0.9 points lower, which is no clear change, since the 95% interval ran from 2.5 lower to 0.7 higher. Graded by Claude Opus 4.6, it was 1.9 points lower.